# Briefing for reviewers of Claude Duet transcripts

Claude Duet sessions are available in beta from the Compliance API's remote session endpoints, where their `product_surface` is `claude_duet`. Access requires a Claude Enterprise organization and a Compliance Access Key with the `read:compliance_user_data` scope. This request fetches one session's messages:

```bash
curl --fail-with-body -sS \
  "https://api.anthropic.com/v1/compliance/apps/sessions/remote/$SESSION_ID/messages" \
  -H "x-api-key: $ANTHROPIC_COMPLIANCE_ACCESS_KEY" \
  -H "anthropic-version: 2026-10-21"
```

Continue through the pages until `next_page` is `null`.

**Expect gaps.** The transcript leaves out some content, and this list is not exhaustive:

- what Claude said during voice calls
- memory, internal tools, and the inputs and results of many other tools
- banners with helpline or election information
- Claude's earlier turns, if the session was moved over from another product

A moved session can therefore lack replies that Claude gave before the move.

**Expect text that the user did not write.** This point holds for every remote session, Claude Duet included. Anthropic's servers can insert text for Claude into a `user` message. Part of that inserted text is left out of the transcript, and the part that is included is not always marked.

**Expect the copy to age.** New messages can be added to a Claude Duet session without any change to its `updated_at` timestamp. Comparing timestamps cannot confirm that a saved transcript is current, so repeat the request above from time to time.